**New to AWS here. I have an access key, a secret key and a third value, `AWS_SESSION_TOKEN`. When I list sessions on Claude Platform on AWS with curl, where does that third one go?**

It goes in a request header named `x-amz-security-token`:

```bash
-H "x-amz-security-token: $AWS_SESSION_TOKEN"
```

In a curl call to List Sessions (`GET /v1/sessions`, beta) on Claude Platform on AWS, the three credential values end up in two places. The access key ID and secret access key are passed together as `--user "$AWS_ACCESS_KEY_ID:$AWS_SECRET_ACCESS_KEY"` for SigV4 signing, while the session token travels in its own header. The word "session" can be confusing here: the AWS session token is a credential, and it is separate from the Managed Agents sessions that the endpoint returns.